**Widening a vector search beyond the raw question**

Embedding a shopper's question and searching a Pinecone index with it returns good product matches, yet the results can be improved. A broader and more varied search over the index brings back more relevant product descriptions. To get that breadth, the question goes to Claude first, and Claude turns it into search keywords that are then used for the lookups. This technique of having Claude generate keywords appears in the Claude Cookbook's retrieval-augmented generation (RAG) recipe for Pinecone, published February 18, 2024 and written for the older claude-2.1 model.